"The gap inventory" is section 5 of the `RULEBOOK.md` template in the Claude Code Migration Kit. It covers decisions about the migration's gap, a placeholder that the user fills in and that the template illustrates with lifetimes, ownership and nullability. Such decisions are "not made by implementers," the agents that translate the code. Implementers look them up in `migration/inventory.tsv`, a file holding one row per site.